# Code review: token accounting in a compacting chat session

The change under review adds traditional compaction to a Python chat app using the Anthropic SDK and `claude-sonnet-4-6`. In this pattern, one summary is generated when a token threshold is reached. Comments compare it with the Claude Cookbook's "Session memory compaction" recipe.

```python
# after each chat response
self.current_context_window_tokens = response.usage.input_tokens + response.usage.output_tokens

# in compact()
self.summary = response.content[0].text
```

**Comment 1: cached tokens are left out.** The cookbook's approximation of context size has three terms: input tokens, cache-read tokens and output tokens. It reads the middle one defensively, and it reports the prompt cache as used when that number exceeds zero.

```python
cache_read = getattr(response.usage, "cache_read_input_tokens", 0) or 0
total_input = response.usage.input_tokens + cache_read
self.current_context_window_tokens = total_input + response.usage.output_tokens
```

**Comment 2: the analysis is stored with the summary.** The cookbook's summarizing prompt asks for analysis inside `<think>...</think>` tags first. Session memory has no use for that text, so strip it.

```python
def remove_thinking_blocks(text: str) -> tuple[str, str]:
    import re
    matches = re.findall(r"<think>.*?</think>", text, flags=re.DOTALL)
    cleaned = re.sub(r"<think>.*?</think>\s*", "", text, flags=re.DOTALL).strip()
    return cleaned, "".join(matches)

self.summary, removed_text = remove_thinking_blocks(response.content[0].text)
approximate_summary_tokens = response.usage.output_tokens - round(len(removed_text) / 4)
```

The last line sizes the summary by taking the output token count and deducting the stripped characters divided by 4. Treat the result as a rough estimate.

**Comment 3: users will notice the pause.** Accurate counting does not change the pattern's main drawback. Summarizing starts only once the context limit is hit, and the user waits until it finishes, which makes traditional compaction slow.